**Decision guide: cma-sandboxes on GKE, EKS or another cluster**

The `cma-sandboxes` Helm chart from the anthropics/anthropic-cli repository adapts to a kind of cluster through its `platform` value, which picks everything that differs between clusters using the logic in `templates/_helpers.tpl`. Begin from the worked values file for your platform in the chart's `examples/` directory, then settle the questions below.

**Where does the Agent Sandbox controller come from?** The chart installs neither the controller nor its resource types. There are two ways to provide them first: the GKE add-on, or the upstream controller with its extensions.

**Do you need a RuntimeClass?** Every cluster needs nodes that run gVisor. On EKS the nodes are enough. On any other cluster, GKE included, you also supply the RuntimeClass that names those nodes. Whichever cluster you use, its CNI (network plugin) must enforce NetworkPolicy. The chart sets up none of these.

**Which sandbox API version applies on `gke`?** There are three cases for the SandboxTemplate and the SandboxWarmPool:

- Left alone, they take `v1beta1` if the cluster serves it and `v1alpha1` if it does not.
- When you render with `helm template`, the output uses `v1alpha1` unless you add `--api-versions extensions.agents.x-k8s.io/v1beta1`.
- When you want to choose the version yourself, set `gke.sandboxAPIVersion`, which names a version instead.